"How we Claude Code" was the title of a workshop at Code w/ Claude 2026 San Francisco, the developer conference run by Anthropic. It was scheduled for May 7, 2026, in a 45-minute slot from 10:00AM to 10:45AM in San Francisco, USA. Thariq Shihipar of Anthropic was the listed speaker. The subject was the way Anthropic's own engineers use Claude Code in their everyday work.